**Q: How do I make a Claude Code rule apply only to my API files?**

A: Add a `paths:` field to the rule's frontmatter, which makes it a path-scoped rule. Rules are markdown files in `.claude/rules/`, and Anthropic's example looks like this:

```
---
paths:
  - "src/api/**"
  - "**/*.handler.ts"
---
All API handlers must validate input with Zod before processing.
```

The rule then loads only when Claude reads files that match the listed patterns. A rule scoped to `src/api/**`, for example, stays out of context during a docs-only session and comes in whenever Claude reads files within the `src/api/` directory.